The redirect URI in Zoom User Authorization OAuth is the callback address to which Zoom sends the user, along with the authorization code, after the user clicks "Allow". The Zoom plugin's OAuth flows guide warns that it must match exactly, and names three details that count toward the match: the trailing slash, the protocol and the port. The guide also says it must match the marketplace app configuration. Its example code reads the value from `ZOOM_REDIRECT_URL`.